To keep Claude oriented, the team behind a course-registration helper glues a hand-written summary of open pages onto the end of every action result. The summary takes code to maintain, and the Claude API already produces one.

With the browser use tool (`browser_toolset_20260801`), your application describes its tabs in a structured `browser_state` block. If a `tool_result` holds both text and that block, the API adds a blank line after your text and then a `Tab Context` footer, so the new tab state reaches Claude with no extra `list_tabs` call. Delete the hand-written summary and send content like this:

```json
[
  { "type": "text", "text": "Clicked element ref_2." },
  {
    "type": "browser_state",
    "tabs": [
      {
        "tab_id": "tab-1",
        "title": "Fall courses",
        "url": "https://example.com/courses",
        "active": true
      }
    ]
  }
]
```

`zoom` results get no footer. Neither do results lacking text (unless they report a download), or an empty `tabs` list on a call without `tab_id`.